An accountant who is teaching herself Python wants Claude to explain a spreadsheet formula. She has her question in a plain string and writes `messages="What does this formula do?"` in her call, then stops, unsure whether a bare sentence is the shape that belongs there.

In the Anthropic SDK for Python, the `anthropic` package for using the Claude API from Python, the `messages` argument of `client.messages.create()` is a list of dictionaries. Each dictionary has a `role` key and a `content` key, as in `{"role": "user", "content": "Hello, Claude"}`. Her question goes in `content`, with `"user"` as the role, and the dictionary sits inside a list even though there is only one:

```python
from anthropic import Anthropic

client = Anthropic()

message = client.messages.create(
    max_tokens=1024,
    messages=[{"role": "user", "content": "What does =SUM(A1:A3) do?"}],
    model="claude-opus-5-6",
)
print(message.content)
```